**A colleague argues that more context always helps, so every schema we have should sit together in our Agent Skill. Is that right?**

Not for a Skill that spans several domains. Content unrelated to the question still takes up tokens once Claude loads it. If someone asks about sales metrics, Claude needs the sales-related schemas and has no use for finance or marketing data.

Organize by domain instead. Give each domain its own file and let `SKILL.md`, the Skill's main file, handle overview and navigation:

```
bigquery-skill/
  SKILL.md
  reference/
    finance.md
    sales.md
    product.md
    marketing.md
```

With this domain-specific layout, the sales question leads Claude to `reference/sales.md` while the other three files stay unloaded. Token usage remains low and the context stays focused on the request.